The `confirmed` set in this Python stream loop for Claude Managed Agents (beta) holds the IDs of the tool calls already answered in the session, and events whose ID is in it are skipped. The code runs for each tool-use event:

```python
if event.evaluated_permission == "ask" and event.id not in confirmed:
    confirmation = {
        "type": "user.tool_confirmation",
        "tool_use_id": event.id,
        "result": "allow" if approve(event) else "deny",
    }
    client.beta.sessions.events.send(session.id, events=[confirmation])
    confirmed.add(event.id)
```

The developer writes `approve()`. It can ask a person or apply a rule, and it should deny when the application runs unattended.